"Change the join in that last query," types an analyst, deep into a session with a SQL-tuning assistant. If the whole history has just been condensed into a recap, the exact query text may no longer be there to edit.

Compaction, the Claude API's beta feature for replacing older turns with a Claude-written summary, does not have to cover everything. Both kinds can leave recent turns word for word.

With compaction on demand, the summary can cover only the older turns. The returned block goes first in `messages`, replacing just the messages it summarizes, and the last few turns reach Claude verbatim.

With compaction at a token threshold, the application pauses after compaction and reinserts the recent turns. On models with preserved thinking, those reinserted turns do not keep their thinking, whereas on-demand compaction can keep it under certain conditions.